An estimator at a kitchen remodeling firm is skeptical about letting an AI assistant near his numbers. His question is direct: when the assistant shows a price for a piece of work or a material, where does the figure come from?

For the Verisk XactRestore plugin for Claude, the answer is Xactware. The plugin's Claude marketplace listing describes it as "Powered by Xactware's pricing and material data." The plugin connects Claude to Verisk's XactRestore so that restoration and remodeling professionals can build estimates by describing the work, and Xactware's data is what powers it. Claude can surface pricing details inside XactRestore workflows, and the plugin's tools include SearchConstructionLineItemsCatalog and GetConstructionLineItemPricing. The estimator can therefore name Xactware as the supplier of the pricing and material data behind the plugin.